A long research conversation in the Claude app and a coding session in Claude Code draw on the same usage limits for anyone on a Pro, Max, or Ultra plan, because those limits are shared across both tools. Subscribers get warning messages when they come close to any limit. To check the remaining plan allocation directly instead of waiting for a warning, run `/status` inside Claude Code.